**Q: The console error for the site inside my MCP App says `frame-ancestors`. I assume I got `frameDomains` wrong and Claude is rejecting my origin?**

An origin that Claude didn't allow produces a Content Security Policy error naming `frame-src`. One that names `frame-ancestors` has two other possible causes.

First, your site's header may omit `https://claude.ai` or the sandbox host, the host under `claudemcpcontent.com` from which your connector's views load. The directive should list both.

Second, the view (the rendered instance of your app's UI in Claude) may have no fixed sandbox host. Without `ui.domain` on the view's `ui://` resource, each conversation gets a different host. Setting it lets conversations share one host, but don't depend on that in every conversation.